`endUserAttribution`, with a capital `U`, is the corrected spelling of a Claude Desktop configuration key for third-party (3P) deployments that shows the signed-in user's identity in the sidebar, account menu, and Code tab. Version 1.25927.0 (2026-08-04) updated the name from `enduserAttribution`. The earlier spelling was still accepted after the change, but it began recording a configuration warning.